No separate image needs to be pulled to generate certificates or fetch the token for an MCP tunnel on Claude Platform (research preview). That work belongs to the setup component, which already sits in the `mcp-proxy` image under the binary name `setup`. A Helm installation triggers it through the chart's hooks and CronJobs. A Compose installation starts it as a one-off container, for example to renew the server certificate:

```bash
docker compose run --rm setup renew-cert --output=dir:/path
```